Step 5 of a no-gap Docker Compose change to a Claude Enterprise MCP tunnel is a single chained command. `OLD` holds the first project's name and `NEW` holds the second's.

```bash
docker compose -p "${OLD:?}" stop tunnel-client && docker compose -p "${OLD:?}" down &&
  sed -i."${NEW:?}" '/^COMPOSE_PROJECT_NAME=/d' .env && rm ".env.$NEW" &&
  printf '\nCOMPOSE_PROJECT_NAME=%s\n' "$NEW" >> .env && unset OLD NEW
```

It stops the old tunnel client, removes the old project, records the new project's name in `.env` and clears both variables. Run it only after the new project's proxy, tunnel client and tool-call checks have passed.